Writers using a screenplay-editing tool can toggle "forget this tangent" on any past exchange and toggle it off again later. Behind the switch, the tool removes or restores Claude's reasoning for that exchange, and afterward later reasoning stops being accepted.

Both directions of the toggle cause damage under preserved thinking on the Claude API, where each `thinking` block's `signature` records the previous thinking block as well as the conversation. Removing a block from the middle of the history invalidates every thinking block after it. Putting a removed block back invalidates the blocks produced while it was gone. For example, drop block 3 of 5 and blocks 4 and 5 fail; drop block 5, receive block 6, then restore 5, and block 6 fails. Safe removals come from the start (oldest first), from the end, or take all blocks, and they stay permanent.